**Q: Do I have to paste our runbook and explain the job to Claude Tag every time an alert comes in? That sounds tedious.**

No, you explain it once. Claude Tag accepts the on-call job and the runbook as a standing responsibility, meaning an instruction that it keeps and continues to act on. Send it as a new message in your on-call channel. Claude saves the instruction for that channel and investigates each paging alert that tags it from then on. For alerts to be picked up without a teammate tagging Claude, proactive replies (Respond automatically) must be on and the alert integration must include @Claude in each alert.